# How to start a new message thread from a compaction block when you use async tools

On a Claude Messages API message thread, threshold compaction (beta) stops at the token trigger and returns a `compaction` block, and the conversation moves to a new thread. This works on the Claude API, Claude Platform on AWS, and Claude in Microsoft Foundry with the beta headers `message-threads-2026-08-12` and `compact-2026-01-12`.

1. **Confirm the summary.** Stop if the block's `content` is `null`. The API would silently ignore that block and the thread would start empty (with the `compact-2026-09-04` header, it returns a 400 error).
2. **Search for running calls.** An async call can have several `tool_result` blocks, and it is running while the latest has `status: "running"`. Check your own copy of every message sent on the thread, including the request that reached the trigger.
3. **If a call is running, leave the thread.** Send the full conversation without `thread`, keep the `compact_20260112` edit, and put the block after the earlier messages. A new thread can't accept the call's later results, even with its turns added after the block, and a create request that keeps earlier messages before a summarized block isn't stored. Wait for a later block with a summary and no running call.
4. **Create the thread.** Put the block alone in the first message, with role `assistant`, and resend your `system` and `tools`:

```json
{
  "model": "claude-opus-5-6",
  "max_tokens": 16000,
  "system": "You are a support agent for Acme. Keep replies short.",
  "thread": { "type": "create" },
  "context_management": {
    "edits": [{ "type": "compact_20260112", "pause_after_compaction": true }]
  },
  "messages": [
    {
      "role": "assistant",
      "content": [
        { "type": "compaction", "content": "Summary of the conversation: the user asked about a late order." }
      ]
    }
  ]
}
```

If you add recent turns after that message, end with a `user` message. A closing `assistant` message with other content risks an unstored request and a 404 error on the next continue request.